**Code review: a nightly job built on Claude Code**

The job resumes a titled session from the shell and also runs a TypeScript step that calls the SDK's `query()`.

```bash
claude -p --resume nightly-triage
```

```typescript
for await (const message of query(/* ... */)) {
  if (foundAnswer(message)) break;
}
```

`foundAnswer` is the job's own helper.

**Comment 1, the shell line.** Approved. Claude Code 2.1.101 (April 10, 2026) improved `claude -p --resume <name>` to take a session title. Make sure that `nightly-triage` was assigned with `--name` or `/rename`.

**Comment 2, the early `break`.** You asked whether leaving the loop early strands anything. Version 2.1.101 improved `query()` to clean up its subprocess and temp files when a consumer breaks out of `for await`. The same cleanup applied to consumers that use `await using`. Require that version or later on the runner.

**Comment 3, hangs.** The pull request mentions a run that never finished on an older build. Version 2.1.105 (April 13, 2026) changed how stalled API streams were handled: after 5 minutes without data the stream aborted, and a non-streaming retry followed.

**Comment 4, traces.** The debugging notes expect prompt and tool detail in spans. Tracing was in beta, and since 2.1.101 sensitive span attributes were emitted only on opt-in. The variables that it honored were `OTEL_LOG_USER_PROMPTS`, `OTEL_LOG_TOOL_DETAILS` and `OTEL_LOG_TOOL_CONTENT`.